**We just bought Claude for Enterprise. I've been through every admin screen and can't find the switch for zero data retention in Claude Code. Where is it hiding?**

You can't find it because there is no such switch. Zero Data Retention (ZDR), under which Anthropic doesn't store Claude Code prompts and responses after replying (except to comply with law or combat misuse), is not part of the standard Claude for Enterprise plan, and an administrator cannot enable it from admin settings. It is available to qualified accounts only, and Anthropic has to enable it separately. The way to get it is to contact Anthropic sales or your Anthropic account team and ask them to confirm that your organization is eligible.